The `show_chart` custom tool of the assistant-ui × Claude Managed Agents quickstart needs no manual reply, since the controller responds the moment the tool renders; closing the tab partway through a turn only delays that reply until the session is reopened. The type of reply matters. Claude Managed Agents rejects a `user.tool_confirmation` aimed at a custom tool id with a 400. What a custom tool expects is a result identified by `custom_tool_use_id`, sent as `user.custom_tool_result`.